Two colleagues at an online grocer finish drafting queries on the same afternoon. Fatima's setup has the company data warehouse connected, while Jun prefers to run everything in his own database tool. Both ask what happens once the SQL is written. The last step of the `/write-query` skill, in Anthropic's Data Analyst plugin, covers both. If a data warehouse is connected, Claude is told to offer to run the query and analyze the results, so Fatima gets that offer and decides whether to accept. If the user wants to run it themselves, the query is ready to copy-paste, which suits Jun. The plugin also lets someone who ran a query manually provide the results for Claude to analyze, so Jun can paste his output back afterward.